The Claude Agent SDK became part of Spotify's Fleet Management infrastructure in July 2025. Fleet Management is Spotify's framework for applying code changes across many repositories at once, and the SDK was integrated into it as a background coding agent. According to Anthropic's case study, the agent operates autonomously over the whole path from a natural language prompt to a merged pull request.